A developer of parking-meter software has one blob of settings for a reviewing agent (model, instructions, tools, repository, run label) and cannot tell which request takes what. Claude Managed Agents splits them across two calls, both carrying the beta header `managed-agents-2026-04-01`. The agent comes first: `name`, `model`, `system` and `tools` go to `POST /v1/agents`. The session follows, since it needs an agent that already exists: `agent`, `environment_id`, `async_tools`, `title` and `resources` go to `POST /v1/sessions`. The two cURL bodies:

```json
{
  "name": "Code Reviewer",
  "model": "claude-opus-5-6",
  "system": "You are a senior code reviewer. Be thorough and constructive.",
  "tools": [{
    "type": "agent_toolset_20260401",
    "default_config": { "permission_policy": { "type": "auto" } },
    "configs": [
      { "name": "web_fetch", "enabled": false },
      { "name": "web_search", "enabled": false }
    ]
  }]
}
```

```json
{
  "agent": { "type": "agent", "id": "agent_abc123", "version": 1 },
  "environment_id": "env_abc123",
  "async_tools": { "type": "enabled" },
  "title": "Code review session",
  "resources": [{
    "type": "github_repository",
    "url": "https://github.com/owner/repo",
    "mount_path": "/workspace/repo",
    "authorization_token": "ghp_...",
    "checkout": { "type": "branch", "name": "feature-branch" }
  }]
}
```